After an eval run on a Claude-powered app, a developer can guess at problems from the summary statistics or open the records of the individual cases and see what happened. The second approach matters more when the app is being improved round by round against a fixed eval. For that reason, hill-climbing with `/claude-api hillclimb` insists on reading the actual transcripts.